# IT ticket (example): DNS record for our Claude sign-in app

**From:** Web team, bookkeeping product
**To:** Whoever manages DNS for `example.com`
**Needed:** At least two days before we submit the app, and preferably sooner

**Background.** We are adding Sign in with Claude, a Beta Service from Anthropic, through an OAuth app in the Claude Console. Publishing that app can ask for a DNS record that proves we control the app's domain, which is the domain of its homepage.

**Why the lead time.** A DNS change can take up to 48 hours to take effect. We didn't wait for submission day to get the record. The checklist on the app's page has a **Prove your domain** step, where we set the homepage and copied the record.

**Homepage checks already done.**

- It is set to `https://www.example.com`. (The **Appearance** tab is the other place to set it.)
- It is on our own domain. Our staging site sits on a hosting service's shared domain, which doesn't qualify.
- We need someone who can change the domain's DNS records, which is the reason for this ticket. That requirement would fall away if our organization had already proven the domain, but it hasn't.

**Request.** Add the TXT record exactly as the Console gave it to us, and reply when it is saved.

**What we do afterward.** We click **Submit for review** on the app's page. If the dialog box shows **Prove your domain**, we click **Check**, and **Continue** once the domain reads **Proven**. The dialog box may also show **Include your connectors**, for submitting connectors with the review, and a checkbox to accept terms. Clicking **Submit for review** again sends the app.